An alert that fires whenever a Claude Messages API response reads nothing from the prompt cache should skip each conversation's opening request. At that point the cache is being written, so zero read tokens is the expected result and needs no investigation. The opening request also has no predecessor: it opts in to cache diagnostics with `previous_message_id` set to `null`, and the response's `diagnostics` field is `null` every time.